To get three opinions on each change to a laundromat's machine-reservation service, a developer created "Reviewer A", "Reviewer B" and "Reviewer C" as identical agents and now maintains three copies of one prompt.

One definition is enough. In a Claude Managed Agents (beta) multiagent session, an agent on the lead's roster can be spawned many times. Each spawn runs in its own thread with a separate context, so three spawns on the same input produce independent passes. List a single concurrency reviewer in `predefined_agents` and ask for the fan-out in the lead's `system` prompt (Python SDK):

```python
system="Make the change yourself. Then, in parallel, send the changed paths and invariants to three Concurrency reviewers and the module path and test command to Test writer. Merge and de-duplicate the reviewers' findings.",
```

The three reviewers and the test-writer task run in parallel, and the lead merges the overlapping findings afterwards.